**`event_deltas[]` on the Managed Agents event stream**

`event_deltas[]` is an optional query parameter of Stream Events, the beta Claude API endpoint for Managed Agents session events. When it is set, that connection also receives streaming deltas, named `event_start` and `event_delta`, while an event is being produced and before the event itself arrives.

```
GET /v1/sessions/{session_id}/events/stream?event_deltas[]=agent.message
```

The deltas are best-effort. When the final event is produced, it carries the complete content.